Reacting to a concrete suggestion is much easier than answering an open question from scratch. A user with strong views on guardrails but none on grader type can accept the suggested grader with one click and change only the guardrail choice. Questions about where inputs come from and what "good" means work alike. `/claude-api build-eval`, from the `claude-api` skill, presents these eval decisions for a Claude app as multiple choice, with its pick listed first and marked "(Recommended)".